**Q: I'm new to this. How do I lay out Claude models and effort levels for a cost search, and where is the answer likely to be?**

Build a grid in which rows are Claude model tiers ordered by capability and columns are effort notches running from low to high. Each cell is one model and effort combination. Before running anything, pre-register a quality floor, meaning you write down the minimum acceptable eval score in advance. Quality rises, weakly, along both axes, so the cells that clear the floor form an upper-right region. Cost rises with effort within each row, and the cheapest acceptable cell sits near that region's lower-left boundary. A staircase walk is the search that traces this boundary.